Strict tool use is switched on per tool, by setting `strict: true` on it in a Claude Platform request. It uses the same grammar pipeline as structured outputs, the feature that makes a response follow a JSON schema. For that reason it falls under identical qualified zero data retention (ZDR) terms. Prompts and Claude's outputs are not stored, only the JSON schema is cached (for up to 24 hours since last use), and restrictions apply to Covered Models.